**Q: Why does the Java code for tagging a Managed Agents vault say `JsonValue.from(...)`? Where does that class even come from?**

`JsonValue` is `com.anthropic.core.JsonValue`, a class in the Anthropic Java SDK, and vault metadata values are wrapped in it. A vault is the Claude Managed Agents (beta) container for MCP server credentials, and metadata is the set of entries you attach to it. The builder is nested inside the params class, as `VaultCreateParams.Metadata.builder()`. Each entry is added with `putAdditionalProperty`, which takes the key and the wrapped value:

```java
import com.anthropic.core.JsonValue;
import com.anthropic.models.beta.vaults.VaultCreateParams;

var metadata = VaultCreateParams.Metadata.builder()
    .putAdditionalProperty("external_user_id", JsonValue.from("usr_abc123"))
    .build();
```

Pass the built object to `.metadata(metadata)` on `VaultCreateParams.builder()`, then send those params to `client.beta().vaults().create(...)`.